**From specification to matrix entry: the MCP extension workflow**

A developer who wants an MCP (Model Context Protocol) client to work with an official extension such as MCP Apps or Tasks starts by studying that extension's specification. Next the client announces its support and reads which extensions the server has declared. The third task is building what the extension's protocol requires, and the last is opening a pull request so the MCP Extension Support Matrix reflects the new support. These four steps make up the procedure for adding extension support to a client.